The words your gateway team uses decide where the LLM gateway credential goes in Claude Code. (An LLM gateway is a proxy between Claude Code and the model provider.)

- A credential that rotates or lives in a vault calls for `apiKeyHelper`.
- The terms "API key" and "x-api-key" point to `ANTHROPIC_API_KEY`.
- The terms "bearer token" and "Authorization header" point to `ANTHROPIC_AUTH_TOKEN`.

If you weren't told the kind, a verification request to the gateway will show whether your choice must change. The variable to begin with in that case is `ANTHROPIC_AUTH_TOKEN`.